**Questions and answers: the Zoom Cobrowse SDK session flow**

*Where is the flow described?*
It appears in the Zoom plugin's cobrowse-sdk skill, in the partner-built section of Anthropic's knowledge-work-plugins GitHub repository. The file is `partner-built/zoom-plugin/skills/cobrowse-sdk/concepts/session-lifecycle.md`. The Zoom plugin is a Claude plugin that helps plan, build and debug Zoom integrations.

*How many steps does a typical session have?*
The skill lists five. A developer initializes the SDK on the customer and agent pages and generates role-specific JWT (JSON Web Token) tokens. The customer then starts a session and receives a PIN, the agent joins using the PIN, and session events track the session's states.

*Which states do session events track?*
According to the skill, the events cover the connected, disconnected and end states of a session. Disconnected and end are named as separate states in that list. Tracking these states is the fifth and final item in the flow.

*What comes before the customer starts a session?*
Two steps precede it in the skill's typical order. SDK initialization comes first and applies to both the customer page and the agent page. Generating the JWT tokens comes second, and those tokens are specific to a role.

*Where does the lifecycle page send readers next?*
It points to two further pages, labeled Get Started and Features (official).